An empty result is not yet final for the most recent days. Records of someone at Anthropic viewing your Claude Platform data can lag the access by as much as 2 business days. With that delay in mind, finding nothing shows no personnel access for all that Access Transparency covers. The result being interpreted is the set of `anthropic_access` events in your Compliance API Activity Feed.